Claude Fable 5.2 and Claude Mythos 5.2 form the only pair of models that share a guide on the Claude Platform "Migration guides" page, which lists guides for moving from previous Claude versions to the latest models. No other models there are combined. Claude Opus 5.6 has a guide of its own, Claude Sonnet 5.6 has another, and Claude Haiku 5.5 has a third.